Amazon Bedrock, as distinct from its `bedrock-runtime` listing, offers mid-conversation system messages (system instructions added inside `messages`) in the Messages API on nine models: Claude Fable 5.1, Claude Mythos 5.1, Claude Fable 5, Claude Mythos 5, Claude Opus 5.5, Claude Opus 5, Claude Opus 4.8, Claude Sonnet 5.5 and Claude Haiku 5.5. No Managed Agents availability is listed for it. Claude Fable 5.2, Claude Mythos 5.2, Claude Opus 5.6 and Claude Sonnet 5.6 are absent.